**It's a beta endpoint, so I assume the beta header is mandatory when I add a service account to a workspace?**

It's optional. Add Workspace To Service Account (`POST /v1/organizations/service_accounts/{service_account_id}/workspaces`), a beta organization method of the Claude API, lists two headers and marks both as optional. `anthropic-version` takes a string, and `anthropic-beta` takes an array of `AnthropicBeta` values.

A curl request can set the version and leave out `anthropic-beta` entirely:

```bash
-H 'anthropic-version: 2026-10-21'
```

Authentication is a separate matter and is required. The call needs an OAuth access token with the `org:admin` scope, and Admin API keys aren't accepted.